**Q: Checking before I start: launch-your-agent doesn't make me set a spend limit in the Console, correct?**

Correct. Anthropic's launch-your-agent skill for Claude Code has no spend-limit step, and nothing is required in the Console for cost purposes. Its only cost default is a quiet one, the iteration bound:

```
max_iterations: 3
```

The bound belongs to the Outcome kickoff (`user.define_outcome`) in the skill's starting setup for an agent on Claude Managed Agents. Apart from that setting, the repository's CLAUDE.md has the skill mention that runs cost cents.